# Worked example: one labeled email and everything around it

An administrator adds one Microsoft Purview sensitivity label to the `sensitivityLabels` list of Claude Desktop's local Microsoft 365 connector. The device runs version 5.1231.0 or later, so Outlook email is checked as well as files. A user's mailbox holds a meeting invitation that carries the listed label, and the user asks Claude about the meeting.

**The invitation.** It is blocked as an email, and so are its attachments.

**The calendar event.** The list doesn't block calendar events, so the event isn't blocked even though its invitation is. The meeting's transcript and any Teams messages about it aren't blocked either, nor are SharePoint site pages and list items.

**A colleague's reply.** The reply quotes the invitation but has no label. A reply or forward that quotes a blocked email is blocked only if it carries a listed label of its own, so this one isn't, quoted text included.

**The reply's attachments.** The colleague attached an image, a text file, and an archive. Because the reply isn't blocked and those file types aren't covered, none of the three is blocked. Copies of them kept in SharePoint or OneDrive wouldn't be blocked either. A PDF attachment carrying a listed label itself would be.

**A mailbox search.** The blocked invitation's headers, such as its subject and sender, can still appear to Claude in search results, as can file names. Attachment and file names also remain visible in listings, and so do the names of OneNote notebooks and sections.